`shopco-data-analyst` is the `name` in the frontmatter of the example skill generated by `data-context-extractor`, in the `data` plugin of anthropics/knowledge-work-plugins. ShopCo is fictional. The other field, `description`, names the company and warehouse, states the context provided and lists numbered "Use when" triggers:

```markdown
---
name: shopco-data-analyst
description: "ShopCo data analysis skill for Snowflake. Provides context for querying e-commerce data including customer, order, and product analytics. Use when analyzing ShopCo data for: (1) Revenue and order metrics, (2) Customer behavior and retention, (3) Product performance, or any data questions requiring ShopCo-specific context."
---
```